**Getting stuck pods onto a fresh tunnel certificate with Helm**

Pods sitting in `Init` after a certificate lapse need two actions on a Helm install of a Claude Enterprise MCP tunnel: a renewal, then a restart. Provided the setup component is the certificate's issuer, trigger the renewal yourself with a temporary Job, substituting your install name if it isn't `mcp-tunnel`:

```bash
kubectl -n mcp-tunnel create job renew-now --from=cronjob/mcp-tunnel-cert-renew
kubectl -n mcp-tunnel wait --for=condition=complete job/renew-now --timeout=120s
kubectl -n mcp-tunnel logs job/renew-now
kubectl -n mcp-tunnel delete job renew-now
```

Deleting the pods that remain in `Init` then restarts them with the new certificate. The temporary Job is created from the CronJob named `mcp-tunnel-cert-renew`.